`timeout` accepts two kinds of value in the Anthropic Python SDK. A float is read as seconds, so `20.0` gives Claude API requests 20 seconds. An `anthropic.Timeout` object offers granular control, with its own `read`, `write` and `connect` values:

```python
import anthropic

client = anthropic.Anthropic(timeout=20.0)
client = anthropic.Anthropic(
    timeout=anthropic.Timeout(60.0, read=5.0, write=10.0, connect=2.0),
)
```